**Why is a tool call my main agent didn't make showing up on the primary thread?**

*First time running a multiagent session in Claude Managed Agents, and I thought I'd mixed up my streams.*

It may well be a subagent's call, and seeing it there is expected. In a multiagent Claude Managed Agents (beta) session, the server cross-posts a subagent's blocking events to the primary thread. A blocking call is one that waits for an answer from you, such as a custom tool call or a tool call that needs confirmation under a permission policy. A client following the primary thread therefore also sees when a subagent is held up on a call.